**Getting a Claude Code background session running after the service exited early**

Suppose Claude Code reports `background service exited before it became reachable` and quotes an error line from the background service that hosts background sessions. Start by correcting the problem that line describes. After that, retry by opening the session or dispatching it once more; that retry is what starts the service again. If you want to know whether any service is up at the moment, the command that checks is `claude daemon status`.